Keeping every valuation output in one place is the reason sensitivity tables sit at the bottom of the main model sheet instead of on a separate sheet. The workbook has two sheets: DCF, for the discounted cash flow valuation with those tables underneath, and WACC, for calculating the cost of capital. Claude is told to build this layout by the dcf-model skill, which Anthropic publishes in its anthropics/financial-services repository.